Each Monday a content lead retypes the same paragraphs about her team's tone and audience before asking an AI for help, and whatever they worked out last week has been lost.

Joe Stych, Zapier's Head of Product Marketing, addressed both problems when discussing Claude Cowork in Anthropic's Zapier Q&A. Custom skills, which are reusable instructions that encode how his team writes and thinks about positioning, make his homepage workflow repeatable. The product marketing context travels with the tool, so he does not re-prompt from scratch. Stych also said the biggest mistake people make is treating Cowork as a conversation that ends. He closes every working session by asking "what should we remember from this?" Claude captures the answer, and by his account everything compounds, with each session making the next one smarter.